**Pre-launch checklist: web access for a Claude Managed Agent**

Run through these items before you ship an agent that uses `web_search` or `web_fetch` in Claude Managed Agents (beta header `managed-agents-2026-04-01`). "Per-tool list" means the `allowed_domains` or `blocked_domains` set on one of those tools.

- [ ] **Allowlist entries fit the environment.** This applies to cloud environments with `limited` networking. Every `allowed_domains` entry on an enabled web tool must be within the environment's `allowed_hosts`, or creating the session returns a 400 error. You have two remedies: extend `allowed_hosts` with the host, or delete the entry from `allowed_domains`.
- [ ] **Later updates pass the same test.** A session update that introduces an entry outside `allowed_hosts` is rejected with a 400 too.
- [ ] **Wildcards are where you need them.** Tool entries include their subdomains automatically, and `allowed_hosts` entries do not. Without a leading `*.`, such an entry matches a single host. For a tool entry of `docs.example.com`, `["example.com"]` is insufficient, while `["docs.example.com"]` and `["*.example.com"]` both work.
- [ ] **Web search is on for the organization.** The **Capabilities** page of the Claude Console controls this. When it is disabled, the session continues but `web_search` calls return error results.
- [ ] **Organization search domains overlap with yours.** If the organization restricts search domains, the agent gets only results that are acceptable to both those restrictions and the per-tool lists.
- [ ] **Redirect targets are permitted.** When the organization has allowed or blocked domains for web fetch, the requested URL and any URL it redirects to must clear the organization's list and the per-tool lists. One exclusion is enough for `web_fetch` to return an error result to the agent.